**Walkthrough: the sequence of a preserved-thinking investigation, with reasons**

An engineer suspects that a chat harness on the Claude API is losing reasoning with Claude Opus 5.5. That model has preserved thinking, under which an edit to earlier history invalidates every `thinking` block after it. The investigation runs in a fixed order.

**First, establish that breaks get reported.** The engineer runs the Python script `drop_block_probe.py` with `--self-test`, which breaks one conversation on purpose and checks that the API says so, using the beta `thinking-binding-controls-2026-08-01`. Until that has been observed, no break count can be believed. The test makes three short calls (a mint and two replays) at the model's normal rates, so the engineer states the cost and gets approval beforehand.

**Second, treat an early surprise as a result.** One of the two replays is unedited. Should the API report a drop on it, a proxy, SDK middleware or serializer in the probe's path is rewriting history in transit. The engineer stops there and logs it as the first finding.

**Third, diff and read.** With the self-test passed, the engineer compares consecutive request bodies and reads the code that builds `system`, `tools` and `messages`. As evidence, the diff ranks second and the code third. They come early because they narrow the search before money goes into replays.

**Fourth, ask the API.** Replaying captured conversations yields the API's own diagnosis, which is the strongest evidence of which edit is at fault.

**Fifth, localize.** The diagnosis names the shape of the edit. The engineer returns to the diff and the code notes to find the line that produces it.